`error` and `drop_block` are the two ways the Claude API can treat a replayed `thinking` block whose `signature` no longer matches its conversation. The signature, on preserved-thinking models such as Claude Fable 5.2 and Claude Haiku 5.5, records the `system` prompt, the `tools` and the messages that came before the block. Where the API enforces this check, failing the request with a 400 error is the default. Discarding the block and continuing happens only after the developer opts in with `drop_block`.